**I added a Claude plugin. Will every part of it behave the same in chat, Cowork and Claude Code?**

Not necessarily. A Claude plugin bundles skills, MCP connectors, and commands and agents into one unit, and Anthropic documents support for each component separately for chat, Cowork, the Claude desktop app and Claude Code. The plugin is saved to your account, so it's available in Cowork and Claude Code without a second install, but each component has its own platform support. For example, chat skips a plugin's agents and hooks, except in a conversation with the unified Claude experience, which combines chat and Cowork. Before relying on a plugin, check "Plugin feature support across platforms" in the Claude docs for the place you plan to use it.